# Annotated transcript: one search, three browser use calls

Suppose `claude-opus-5-6` is working through the Claude API with the browser use tool (`browser_toolset_20260801`). An earlier `read_page` result labeled a search box `ref_3`. The next assistant turn contains these blocks:

```json
[
  {
    "type": "tool_use",
    "id": "toolu_01D7FLrfh4GYq7yT1ULFeyMV",
    "name": "left_click",
    "toolset_name": "browser",
    "input": { "target": { "type": "ref", "ref": "ref_3" } }
  },
  {
    "type": "tool_use",
    "id": "toolu_01Ez4kLb1nQ2vXo8sJ9pWm3c",
    "name": "type",
    "toolset_name": "browser",
    "input": { "text": "install" }
  },
  {
    "type": "tool_use",
    "id": "toolu_01FkP8rTz6uYh2mNq4LsXw7v",
    "name": "key",
    "toolset_name": "browser",
    "input": { "text": "Enter" }
  }
]
```

**Note 1: the count.** A turn may hold one call to a member tool or several. Several together are called a batch action. Code that reads only the first `tool_use` block in `response.content` would miss two of the three here, so walk through all of them.

**Note 2: the inputs.** The click names its `target` by element reference, the kind of label that `read_page` and `find` produce. The alternative form is a viewport coordinate, read from `target["x"]` and `target["y"]`. The `type` member receives `text`. A `navigate` call, had there been one, would have received `url`.

**Note 3: the order.** Click first, type second, press Enter last. Later calls usually rely on earlier ones, so they run one at a time in the listed sequence and never concurrently.

**Note 4: the reply.** The application sends a single new `user` message with three `tool_result` blocks. Each is tied to its call through `tool_use_id` and repeats `toolset_name`. The first looks like this:

```json
{
  "type": "tool_result",
  "tool_use_id": "toolu_01D7FLrfh4GYq7yT1ULFeyMV",
  "toolset_name": "browser",
  "content": "Clicked element ref_3."
}
```

Leaving any of the three calls unanswered makes the API reject that request.